Appointments and deadline calculations each have a tool among those that link Claude with Filevine. For appointments, the exact tool name is `get_fv_app_Appointments`; for deadline calculations, it is `get_deadlines_timely_calculations`, which lacks the `fv_app` part seen in the first name. The Claude marketplace lists the pair under the Filevine API Connector.